`anthropic_compliance_settings` is a resource in the Anthropic Terraform provider, whose code lives in the GitHub repository anthropics/terraform-provider-anthropic. It controls whether the Compliance API is turned on for the organization. The provider, which is public beta pre-release software, manages an Anthropic organization and its Claude Managed Agents resources as code, and this resource covers the on-or-off setting of the Compliance API.